**I don't want to build anything, I just have a VillageSQL error message I don't understand. Can the VillageSQL Skills plugin help with that?**

Yes, that is the job of vsql-docs, one of three skills in the VillageSQL Skills plugin in the Claude marketplace. It answers a VillageSQL question from the published documentation at villagesql.com/docs. The skill is meant for cases where a user asks how a VillageSQL feature, extension, SQL statement, system variable or error message works, so an unfamiliar error message falls within its scope. VillageSQL is MySQL with extensions.